Building a strong prompt from scratch for a common use case is one of four outcomes that Anthropic sets for its course on prompting Claude. The other three are mastery of a good prompt's basic structure, an understanding of where Claude is strong and where it is weak, and the ability to spot common failure modes and learn the '80/20' techniques that address them. These goals appear in the introduction to the Prompt Engineering Interactive Tutorial in the GitHub repository anthropics/courses.